The Flutter module map of the partner-built Zoom plugin for Claude, published in the anthropics/knowledge-work-plugins repository, ends its list of media and session helpers with one line: "subsession, whiteboard, virtual background, phone/CRC helpers". By the map's account, the Zoom Video SDK for Flutter therefore includes helpers in these four areas in addition to its audio, video, share, chat, recording, live stream and live transcription helpers. The map names the areas only and gives no class or method names for them.